`AWS_ENDPOINT_URL`, `AWS_ENDPOINT_URL_BEDROCK`, and `AWS_ENDPOINT_URL_BEDROCK_RUNTIME` are AWS SDK variables that Claude Code checks when the managed `allowedProviders` list (v2.1.285 or later) is set. If they point outside Amazon Bedrock's own service, they need a pin: the variable's value set in a managed `env` block, which the session's value has to equal. Redirecting traffic this way doesn't change how the session is classified. It stays under the `"bedrock"` entry and doesn't become a `"customEndpoint"` session.